A root that expires in a month illustrates how the certificate options of an MCP tunnel in Claude Enterprise differ. It is still within its validity period, which every certificate authority (CA) that you provide must be. Whether it passes on validity then depends on the option. With **Your own server certificate**, nothing more is asked of its dates. It falls short where more than 90 days must remain, and that threshold belongs to **Your own CA**.